**A friend told me WeInc's Copy Any Design plugin shows you a preview in less than a minute. Is that really what they claim?**

Yes, your friend has it right. WeInc says that Copy Any Design, its plugin in the Claude marketplace, returns a preview link in under a minute, and that it usually arrives within half a minute. The link comes back in the chat, after you share a link, screenshot or mock-up of the design you want rebuilt. Both timings are WeInc's own figures, and the half-minute one is described as the usual case. The preview is a separate step from going live, since WeInc says nothing goes public without your approval.